**Q: If I had to explain to my manager in one sentence what separates Claude Platform on AWS from Amazon Bedrock, what would I say?**

Tell them it comes down to who runs the inference stack. Anthropic operates Claude Platform on AWS, and AWS operates Amazon Bedrock. The role of inference data processor follows the operator: Anthropic holds it on Claude Platform on AWS, and AWS holds it on Bedrock.

Bedrock has two offerings for Claude, `bedrock-mantle` and `bedrock-runtime`. They expose different APIs, but on this question they match, since AWS is both operator and inference data processor for each. All three routes let you use Claude through AWS, so the AWS account alone doesn't tell you who is running the models.